# Design note: assumptions to revise in an internal Claude admin dashboard

**Context.** An internal dashboard shows a company's Claude administrators, its members' plugin versions and their saved instructions. Its design dates from 2026. Three Claude Platform releases from January 2027 touch assumptions that were built into it.

**Assumption 1: admins cannot be changed from the dashboard.**
On January 7, 2027, the Admin API gained the ability to manage admins in most Claude Console organizations. *Decision:* plan an admin-management panel on the Admin API. The release covered most organizations, not all, so the team first confirms that its own organization is included.

**Assumption 2: a member's plugin version matches the latest Git sync.**
Also on January 7, 2027, Git-synced updates to member-owned plugins became able to wait for their content scan, with the member keeping the plugin version they already had. *Decision:* a member on the previous version is no longer flagged as a sync failure automatically, because an update waiting for its scan is one possible explanation.

**Assumption 3: every member's saved instructions are returned.**
Two days earlier, on January 5, 2027, the user preferences endpoint of the Compliance API began to withhold some members' saved instructions. That endpoint was in beta at the time. *Decision:* the dashboard stops treating missing instructions as proof that a member saved none, and it labels the panel as depending on a beta endpoint.

| Panel | Product area | Release date |
| --- | --- | --- |
| Admins | Admin API | January 7, 2027 |
| Plugin versions | Member-owned plugins | January 7, 2027 |
| Saved instructions | Compliance API | January 5, 2027 |